**Q: I want to record a walkthrough of our connector's Continue with Claude step, but it only appeared the first time. How do I bring it back?**

Remove the connector from Claude and add it again. Someone who already has the connector and has completed sign-in to your product isn't offered the dialog box until they do that.

Look at the connector's button as well. When it reads **Reconnect** or **Re-authorize**, which can happen after a failed connection, Claude displays no dialog box. For repeated takes, your connector's test page on claude.ai shows the dialog box at every click of **Connect** or **Test again**. Since sign-up from your connector is a beta feature, the flow you record may change.